**Prompt cache clock in the Claude Code VS Code extension**

The prompt cache clock is a clock icon in the prompt box of the chat panel in the Claude Code VS Code extension. It estimates how much time the conversation's prompt cache has left before expiring. The countdown begins at the cache's lifetime, either five minutes or one hour, and starts over with each response that uses the cache. Actions that invalidate the cache do not reset the clock, with compaction as the one exception.